If all a Go program needs to know is whether an agent was archived successfully, the returned result can be ignored. For Claude Managed Agents, the line begins with `_, err =` so that only the error is kept, and an `err != nil` test comes next. The call on the right-hand side receives a context, the ID of the agent and an empty `anthropic.BetaAgentArchiveParams{}`. In the beta namespace of the Anthropic Go SDK, that call is `client.Beta.Agents.Archive`.

```go
_, err = client.Beta.Agents.Archive(ctx, agent.ID, anthropic.BetaAgentArchiveParams{})
if err != nil {
    panic(err)
}
```